Session store entries in the Claude Agent SDK are normally keyed by an encoding of the working directory. From v0.3.234 onward, a TypeScript query can be keyed by a name you choose, which then also governs that query's `resume` and `continue` lookups. The setting is `CLAUDE_CODE_PROJECT_DIR_NAME`, placed next to `CLAUDE_CONFIG_DIR` in the query's `env` option. The query option alone does not reach standalone helpers like `deleteSession` and `listSessions`: they have no `env` parameter and look at the process environment. For them, the host process environment needs `CLAUDE_CONFIG_DIR` and the identical name too.